stderr is where Claude Code's startup warnings appear in non-interactive mode with text output, provided the run isn't a background session. Before v2.1.305, stderr was the place to look in interactive sessions as well. That included the permission-rule warnings, such as `⚠ Deny rule Bsh matches no tool · check for typos`, which now show as rows below the startup banner.